Students using a homework helper sometimes paste thirty links at once, and the developer wants a ceiling on how many pages get opened for a single question.

The `max_uses` parameter of Claude's web fetch tool provides it in the Messages API. It limits how many web fetches happen in one turn. No limit applies by default, so leaving it out sets no ceiling:

```json
{"type": "web_fetch_20250910", "name": "web_fetch", "max_uses": 5}
```

Failures use up the allowance too. If two of a student's links are dead and Claude tries them, only three fetches remain out of the five. The developer should pick a number with broken links in mind. One exception applies to Resumable Messages, which are in beta: a turn resumed with a resumption token can exceed `max_uses`.